"Fetch five pages and hope that was everything" is the current logic in a wall display at a catering platform, which shows recent Claude organization events. On busy days it falls behind, and on quiet days it wastes requests.

The Compliance API Activity Feed, which records who did what and when, signals when a reader has caught up. Activities are returned newest first, and when two share the same `created_at`, activity ID decides their order. An incremental read uses a cursor:

1. Walk pages forward by `before_id`, starting from the stored cursor.
2. Continue until a response has `has_more` set to `false`, which means that the present has been reached.
3. Take the `first_id` of that final response as the new cursor for the next run.

The number of pages then follows the actual volume of events.